**Q: A coworker told me the MCP part of the Claude with Amazon Bedrock course only shows how to define tools. I need to write a client too, so should I look elsewhere?**

Your coworker has only part of the picture. The Model Context Protocol (MCP) module of the Claude Academy course "Claude with Amazon Bedrock" does teach defining tools with MCP, but clients are covered as well, in lessons on MCP clients, implementing a client, and prompts in the client. The module also includes project setup, the server inspector, defining resources, accessing resources and defining prompts. An introduction to MCP comes first, and an MCP review lesson and a quiz come last.